Initializing a filing tracker, reporting deadlines, updating status, sweeping open items, auditing and exporting are each chosen with a flag in Anthropic's Corporate Counsel plugin (corporate-legal, in the anthropics/claude-for-legal repository). The full set of options, including the optional day count, report upload and export format, is written in one line of skill metadata:

```yaml
argument-hint: "[--init | --report [--days N] | --update [--from-report] | --sweep | --audit | --export [--format csv|table]]"
```

That hint belongs to the `/entity-compliance` command.